# Choosing a Claude Cookbook recipe for long-running conversations

An agent that works for a long time accumulates conversation history and eventually meets context limits, the bound on how much text the model can take in at once. The Claude Cookbook (platform.claude.com/cookbook) has four recipes on this problem, and they answer different questions.

**You haven't picked a strategy yet.** Start with "Context engineering: memory, compaction, and tool clearing" (March 2026). It compares those three strategies for long-running agents and explains when each one applies, what it costs, and how they compose, meaning how they work together in one agent.

**Your agentic workflow keeps running into context limits.** Compaction means compressing earlier conversation history so that it takes less room. "Automatic context compaction" (November 2025) does this compression automatically in long-running agentic workflows.

**You want compaction to be instant.** "Session memory compaction" (January 2026) manages long-running Claude conversations with instant session memory compaction. Its two ingredients are background threading and prompt caching.

**The agent needs memory that persists.** "Memory & context management with Claude" (May 2025) builds AI agents with persistent memory, using Claude's memory tool together with context editing.

| Need | Recipe | Date |
|---|---|---|
| Compare strategies and their costs | Context engineering: memory, compaction, and tool clearing | March 2026 |
| Compress history automatically | Automatic context compaction | November 2025 |
| Compact instantly | Session memory compaction | January 2026 |
| Keep persistent memory | Memory & context management with Claude | May 2025 |

The two compaction titles are easy to confuse. The one built on background threading and prompt caching is the January 2026 recipe, "Session memory compaction."